Mixed traffic is a problem when an existing Claude Platform workspace is about to get Enterprise Frontier Safeguards (EFS). Anything besides its customers' traffic should be moved out first. The customers' user profiles also need approval, and their IDs need to be sent, ahead of the switch. The order matters because, once EFS is on, Anthropic can turn away any request that doesn't have an approved user profile ID.